**Custom audience mapping** is a setting on the **Advanced** tab of the Keycloak client for a self-hosted Claude Managed Agents deployment. It maps from the deployment's identity provider to the realm's issuer URL, such as `https://keycloak.example.com/realms/tickets`. To test how the realm handles workload authorization grants, change its value and have the test agent, whose user has every scope's role, call a tool. The session's deployment log must have an `answer` of `invalid_grant`.